Noel, a project manager, marks the Zoom chat channels and people he is working with most, and unmarks them when a project ends. He wants a small app to do the marking for him and cannot tell whether it belongs with channel or contact permissions.

It belongs to a different family. In the classic OAuth scopes reference of the Zoom plugin, kept in Anthropic's knowledge-work-plugins repository at `skills/oauth/references/classic-scopes.md`, the matching scope is `chat_event:write`. A scope is a named permission an app requests, and this one is described as "Manage your chat event info". It has a single associated API: Star or unstar a channel or contact user.

That one API handles both directions and both kinds of target, so Noel's app requests `chat_event:write` to star channels and contacts when a project starts and unstar them afterward.